An explicit task set is the reason to select tau2-bench tasks with `--task-ids ...`; the alternative, `--num-tasks N`, just slices the list as `tasks[:N]`. Repeated trials in the sweep are independent reruns and carry no seed, since tau2 forwards `--seed` to the LLM call and Anthropic ignores it, so the flag is left off. Both points are given in `references/tau2-bench.md`, part of the eval-audit-and-sweep skill in Anthropic's Picking the Right Model workshop.